"claude.ai sync" is the label that appears on synced skills in Claude Code's Skills list. It marks skills that were enabled on a user's claude.ai account and synced to a Claude Code terminal session signed in with that same account. Anthropic's changelog entry "Your claude.ai skills and plugins come with you to Claude Code" illustrates this with a Skills list of five skills, each carrying the label.